A developer advocate is adding a sample script to the Anthropic SDK for Ruby and doesn't know how strict its type checking should be. CLAUDE.md in anthropics/anthropic-sdk-ruby says examples are executable scripts, linted and type-checked with everything else. A client example begins with these elements:

```ruby
#!/usr/bin/env ruby
# frozen_string_literal: true
# typed: strong

require_relative "../lib/anthropic"
```

The `# typed:` comment is the sigil that Sorbet, the type checker, reads, and it should match neighbouring examples of the same kind. Client and streaming examples are `typed: strong`. Tool runner examples are `typed: true`. The other `BaseModel`/`BaseTool` DSL examples (tools, structured output, input schemas) can't type-check today, so they stay `typed: false` or unsigilled, where Sorbet checks little beyond syntax and constant names.